Version 1.0.0 of the google-cloud-sdk package in Anthropic's TypeScript SDK came out on 2026-10-21 and added support for the new API version 2026-10-21. The release notes listed this support both as a feature and as a breaking change, so it deserves attention when upgrading from an earlier release such as 0.2.0 or 0.1.0.